The string formats `date`, `time`, `date-time`, `duration`, `email`, `hostname`, `uri`, `uuid`, `ipv4` and `ipv6` are all usable in a schema for Claude structured outputs, which hold responses or tool inputs to a JSON schema.

```json
{
  "type": "object",
  "properties": {
    "starts_on": {"type": "string", "format": "date"},
    "link": {"type": "string", "format": "uri"}
  },
  "additionalProperties": false
}
```

Length rules are a different matter: `minLength` and `maxLength` are not supported. The Python and TypeScript SDKs strip them from Pydantic models and Zod schemas and validate them client-side, while a raw schema goes to the API unchanged.